**Comparing catch-up and get-to-know in the Bondery plugin**

Bondery, a plugin in the Claude marketplace that its listing describes as a personal relationship manager (PRM), has two skills that concentrate on a single person. They are called catch-up and get-to-know, and they differ in depth and in what they cover.

| | catch-up | get-to-know |
|---|---|---|
| Purpose | A briefing on one person | Deep research on one person |
| Timing | Before a meeting, a call or a catch-up | Before you meet them |
| Coverage | Identity, recent interactions, important dates, relationships, groups and tags | What they do, what you have in common and who you both know |
| Access | Read only | Read only |

The catch-up skill works through six kinds of information about the person, from their identity to their tags. The get-to-know skill is organized around three questions, and it answers them using what Bondery holds. Two of the three concern the user as well as the contact: common ground and shared acquaintances.

Both skills are read only, a label they share with a third skill, reach-out. That sets them apart from remember and share-person, the two Bondery skills that need Full access.